The two-person team behind a bike-repair scheduling tool wants Claude to summarize mechanics' notes, but they would rather not add an Anthropic organization to the things they look after. Their project is already on Google Cloud.

Claude Models on Google Cloud (Google managed) fits that preference. Google operates the Claude models as part of Google Cloud's Agent Platform, and no Anthropic organization is involved. Google Cloud manages the rate limits and bills the charges as Agent Platform usage, which appears on the team's Google Cloud bill.

To start, they enable the Agent Platform API, `aiplatform.googleapis.com`, on the project and use the Anthropic SDK client whose name contains `Vertex`, such as `AnthropicVertex`. The alternative, Claude Models on Google Cloud (Anthropic managed), would give the project a new Anthropic organization, with rate limits managed by Anthropic and billing through Google Cloud Marketplace.